**Permission rules are read, hooks stay idle: a Claude Code mode**

Suppose that a Claude Code run picks up the permission rules from your settings files, yet the hook you placed in `~/.claude/settings.json` never fires and the MCP server from the project's `.mcp.json` never starts. That combination is expected in bare mode, the faster-starting mode selected with `--bare`. Settings files are still read there, while those hooks and project MCP servers are left unrun.